**`builtinBrowserDefaultDomainPolicy` and flagged sites**

`builtinBrowserDefaultDomainPolicy` sets the site policy for the built-in browser in Claude Desktop on third-party (3P). Besides deciding which sites Claude can open, it governs sites that Anthropic's site safety check flags for confirmation instead of blocking. With the default, `allow`, Claude asks the user before every action on a flagged site. With `block`, a flagged site listed in `builtinBrowserAllowedDomains` can be used without those questions.

```json
{
  "builtinBrowserEnabled": true,
  "builtinBrowserDefaultDomainPolicy": "block",
  "builtinBrowserAllowedDomains": ["docs.example.com"]
}
```

A site that the safety check blocks outright stays blocked to Claude, even when it's listed.